A plugin or skill was configured for @Claude in admin settings, yet it fails to load. Finding the cause from inside a running session, and saying how to fix it, is one of two jobs done by a single Claude Code plugin. Its other job is explaining how @Claude is configured: agents, agent scopes, identity profiles, connections, GitHub repos and custom instructions. The plugin that does both is claude-tag-troubleshoot, from Anthropic's anthropics/claude-tag-plugins repository.